**A schema that no JSON can match, and why you'd send one**

An object that requires a `next` property pointing back to the whole schema never ends, so nothing conforms to it:

```json
{
  "type": "object",
  "properties": {
    "next": { "$ref": "#" }
  },
  "required": ["next"],
  "additionalProperties": false
}
```

Recursive schemas are unsupported in Claude structured outputs, but the API takes this one, which is meant strictly for testing. Sent as a raw JSON schema with a brief prompt and `max_tokens` of at least 1,024 (a lower limit can be hit first), it makes a model that returns the stop reason, one later than Claude 5.5, end with `schema_enforcement_failed`.